**Scholar Sidekick: an overview**

Scholar Sidekick is a plugin listed in the Claude marketplace. It is built on MCP (Model Context Protocol), and it gives an assistant tools for working with scholarly references. It does four kinds of work: it resolves scholarly identifiers into structured bibliographic metadata, formats citations, exports references, and runs retraction, open-access and citation-verification checks.

A scholarly identifier is a code or address that points to a published record, and resolving it means retrieving the bibliographic metadata behind it. Scholar Sidekick resolves eight types: DOI, PMID, PMCID, ISBN, arXiv, ISSN, NASA ADS bibcodes and WHO IRIS URLs.

Formatting relies on CSL (Citation Style Language) styles, each of which defines how a reference is written out. Scholar Sidekick supports 10,000+ of them. Its listing names Vancouver, APA, AMA, IEEE, Chicago, Harvard, MLA, Nature, BMJ and Lancet as examples and notes that there are many more.

Six tools carry out this work:

| Tool | Role |
|---|---|
| `resolveIdentifier` | It turns an identifier into structured metadata. |
| `formatCitation` | It writes a citation in a CSL style. |
| `exportCitation` | It exports references to a bibliographic format. |
| `checkRetraction` | It runs the retraction check. |
| `checkOpenAccess` | It runs the open-access check. |
| `verifyCitation` | It runs the citation-verification check. |

The first three tools take a reference from raw identifier to finished output. The last three examine a citation and report on its standing.